A team lead named Ruth rehearses a demo of an agent that learns from past bugs. On the second run the agent already has notes from the first, so the demo no longer starts from nothing.

The Claude Cookbook's Python notebook on memory and context management with Claude Sonnet 4.6 solves this by wiping its `MemoryToolHandler`, the client-side handler for Claude's memory tool. The call deletes all memory files so that repeated runs give consistent results:

```python
from memory_tool import MemoryToolHandler

memory = MemoryToolHandler(base_path="./demo_memory")
memory.clear_all_memory()
```

Ruth keeps that line for rehearsals but reviews it before her team ships anything. Clearing all memory permanently removes the learned patterns, so a production application should weigh the step carefully. The suggested alternatives are selective deletion and organizing memory into project-specific directories.